**How the claude-tag-oncall plugin gets its data**

claude-tag-oncall is a plugin in the anthropics/claude-tag-plugins repository that gives @Claude oncall skills in Slack, such as alert triage and incident investigation. It can start with no external tool connected. In that state its skills ask people for pastes and links, and where a team's alerts already post into Slack, the plugin has Claude work from those posts directly.

Direct access to a tool comes through an agent connector. This is a credential that a workspace admin configures and that Claude itself holds and uses directly. If no agent connector reaches the data an investigation needs, the plugin turns to the people in the thread: Claude is to ask them for a paste, an export, or a link pinned to the time window, and to make that request once per audience.

The plugin counts two kinds of data signal as important. One is data already in hand, meaning the alert's text, pastes and bot posts. The other is connector access. They are used together, so Claude reads what it holds while it pulls the live signal through whichever connectors it can reach, instead of taking up one only after the other.

Although no connector is required, the plugin's README singles out one kind. In its words, "a monitoring connector is extremely important, not a nice-to-have". Without a connector there is no live metric access at all. The investigation then reads the text of the alert in place of the signal behind it, and it cannot establish onset, magnitude or scope.